"We know which model and which platform we want. What else is there to build with?" A solutions architect at an asset manager asks this after settling on Claude and Amazon Bedrock for an agent project. Anthropic's financial services guide to building autonomous AI agents names four further services and solutions that support agentic development on AWS:

- Anthropic's Financial Analysis Solution (FAS), for building custom financial services agents
- Model Context Protocol (MCP), for giving agents secure access to relevant data and tools
- Strands Agents SDK, for building and running agents with minimal code
- Amazon Bedrock AgentCore, IaaS for deploying and operating agents at scale

Each entry comes with its own stated purpose, so the architect can match the four against the stages of the project, from building an agent to operating it.